**What `limit` controls in Claude usage and cost queries**

In Claude Platform's Usage and Cost Analytics API (beta), `limit` is a page size. Two situations show why it shouldn't be read as a cap on total rows.

**Case 1: the Python SDK keeps paging.** This query finds the users, service accounts, and API keys with the most requests in September 2026. Grouping by `actor`, the identity each request is attributed to, and ordering by `requests` puts the busiest first.

```python
import itertools
import anthropic

client = anthropic.Anthropic()

rows = client.beta.organization.analytics.usage.list(
    starting_at="2026-09-01T00:00:00Z",
    ending_at="2026-10-01T00:00:00Z",
    group_by=["actor"],
    order_by="requests",
    limit=25,
)

for row in itertools.islice(rows, 25):
    print(f"{row.group.actor}: {row.usage.requests}")
```

The SDK fetches the remaining pages as the loop reads results, so a plain `for row in rows` visits every actor. The `islice` call is what stops the output at 25.

**Case 2: cost-only dimensions expand a page.** `GET /v1/organizations/analytics/cost` takes the same filters, dimensions, and time buckets as the usage endpoint, so `group_by=["actor"]` works there as well. It also offers `cost_type` and `token_type`, which exist nowhere else. These two sit outside both counting rules: they don't use up any of the five `group_by[]` slots, and `limit` ignores them. A page requested with `limit=25` can therefore arrive with more than 25 rows, and code that sizes a buffer or asserts on page length has to allow for it.

Adding either dimension also removes request counts from the result, because `cost.requests` is `null` on all rows. A report that needs both a cost-type breakdown and request counts per actor can take the counts from the query in Case 1.